A three-person team behind an event-planning assistant would like more say over its Claude data, such as using its own encryption key, but nobody wants to run a storage bucket.

Enterprise Data Controls suits this case. With it, a workspace stays on Anthropic-managed storage, and on Claude Platform the organization can still use a customer-managed key and turn off Anthropic Human Review for additional control over its data.

The alternative is Enterprise Frontier Safeguards (EFS), which is in beta and open to eligible organizations. The two differ mainly in where Sealed Safety Data is stored. EFS writes it to storage the customer owns, which makes EFS Zero Data Retention (ZDR). On Anthropic-managed storage, Anthropic stores encrypted copies of prompts and responses, so that workspace isn't on EFS. If the team later wants ZDR through EFS, it will need customer-owned storage after all.